**Q: Cheat sheet for `.with_raw_response` on `anthropic` 1.x, sync and async?**

Three fixes apply when moving raw-response code to version 1.x of the `anthropic` Python SDK. With `raw` as the object that a `.with_raw_response` call returns:

| Before | Sync on 1.x | Async on 1.x |
|---|---|---|
| `raw.text` | `raw.text()` | `await raw.text()` |
| `raw.content` | `raw.read()` | `await raw.read()` |
| `raw.parse()` | `raw.parse()` | `await raw.parse()` |
| `raw.json()` | `raw.json()` | `await raw.json()` |

The switch from attributes to methods (`.text()` and `.read()`) holds everywhere, in synchronous and asynchronous code. The `await` on all four methods is for async code only. The third fix concerns typing: any `LegacyAPIResponse` annotation must be replaced.